**Postmortem exercise: the hedge that fixed nothing**

A team running an order assistant on the Claude API saw a small share of tasks take far longer than the rest. They added hedged requests: when a task passed a deadline, the code started a second attempt and kept whichever attempt finished first. The bill rose, the slowest tasks stayed slow, and a few orders were placed twice. The review found four mistakes.

*The operation was not safe to repeat.* With a hedge the work can run twice, so it belongs only on operations that tolerate that. Placing an order does not qualify.

*Nobody had asked why the tasks were slow.* Hedging is expected to help mainly where slowness comes from stalls or from sampling variance. Many of these tasks were simply long, and a long task gets a long second attempt. Each task that crossed the deadline still paid for that attempt. Cancelling the slower attempt would have reduced the charge, but the extra cost grows with the share of tasks that reach the deadline.

*Rate limits explained the remaining slow tasks.* Logs showed requests that received a 429 rate-limit error and were retried. Those retries had become the tail of the latency distribution. The remedy is headroom: running traffic far enough under the rate limits that such retries stay rare.

*The SDK client settings had never been reviewed.* The client's timeout and retry settings help bound the slowest tasks, and the team had not compared them with the latency target for the product.

Actions: remove the hedge from order placement, restore rate-limit headroom, and check client timeouts and retries against the target before considering a hedge for read-only lookups.